**Keeping minors from posting with one more category**

Preventing minors from creating content is a goal that a website can express by adding the category "Underage Posting" to the list it uses for moderation with Claude. The addition is possible because unsafe categories are customizable. It would join the twelve in Anthropic's example, which are Violent Crimes, Non-Violent Crimes, Sex Crimes, Sexual Content, Child Exploitation, Self-Harm, Hate, Conspiracy Theories, Indiscriminate Weapons, Intellectual Property, Privacy and Specialized Advice.